`onUserVideoStatusChanged` holds the correct video subscription pattern for the Zoom Video SDK for Windows, as shown in the Zoom plugin's Windows API reference. The handler loops over the user list, skips the local user, confirms that the video pipe exists and that video is on, and only then subscribes.

```cpp
void onUserVideoStatusChanged(IZoomVideoSDKVideoHelper* helper, 
                               IVideoSDKVector<IZoomVideoSDKUser*>* userList) {
    IZoomVideoSDKUser* myself = sdk->getSessionInfo()->getMyself();
    
    for (int i = 0; i < userList->GetCount(); i++) {
        IZoomVideoSDKUser* user = userList->GetItem(i);
        if (user == myself) continue;  // Skip self
        
        // Check if video is actually on
        IZoomVideoSDKRawDataPipe* pipe = user->GetVideoPipe();
        if (pipe) {
            ZoomVideoSDKVideoStatus status = pipe->getVideoStatus();
            if (status.isOn) {
                // NOW it's safe to subscribe
                IZoomVideoSDKCanvas* canvas = user->GetVideoCanvas();
                canvas->subscribeWithView(hwnd, aspect, resolution);
            }
        }
    }
}
```